A conference moderator will lead a panel on how insurance leaders judge whether AI spending is worthwhile. To open the discussion, he wants a chief executive's own words on the test that a project must pass.

Eric Andersen, President and CEO of AIG, gives one in Anthropic's case study "Reinventing commercial underwriting." He says of AIG's approach to AI and its work with partners like Anthropic that "it has to create value for clients and colleagues." Andersen then spells out both sides: "Every workflow we build should help our colleagues work faster, smarter and more consistently, while improving the experience and outcomes for our clients." He lists what that means in practice as "better speed, sharper underwriting, more responsive claims service, faster turnaround times and greater confidence for the people and businesses we serve." The moderator can read these lines aloud with Andersen's name and title.